# Reading removal events correctly: a comparison

Several activity types in the Compliance API feed (`GET /v1/compliance/activities`) have "deleted" or "deletion" in their names, and they do not all mean that content is gone.

**A Smart Report: permanently removed.** `claude_insights_report_deleted` applies to an archived Smart Report, an aggregate analysis of the organization's usage. An organization admin deleted it, or the delegate who ran it did, a delegate being a member allowed to run reports on a limited scope. The document was removed. Whether the entry also disappeared from the organization's report list is given by `purge_confirmed`.

**A Smart Reports template: removed, with its reports intact.** `claude_insights_report_template_deleted` is a permanent deletion by an admin. Reports started from that template stay.

**A sync source: disconnected.** `claude_project_sync_source_deleted` means that a source was detached from a Claude project's knowledge base. Its siblings are `claude_project_sync_source_created` for a new connection and `claude_project_sync_source_updated` for a configuration change.

**A bulk request: failed, and only partly itemized.** `claude_project_document_bulk_deletion_audit_truncated` reports a failure. A request to delete many documents from a Claude project failed, and the number requested exceeded the number individually written to the audit log. `claude_project_file_bulk_deletion_audit_truncated` says the same about files. Counting individual entries will understate the size of such a request.

**A project: deleted or archived.** These are two types, `claude_project_deleted` and `claude_project_archived`, so a query for one does not return the other.